**Tokens** totals on the **Desktop usage** page, which reports on Claude Desktop third-party (Desktop 3P) deployments, leave out cached tokens. The organization's inference provider also bills for cached tokens, so the totals don't cover every billed token. The **Export** button downloads a CSV file with the input, output, and cached tokens, plus any estimated cost, of each member who matches the **Team** table's search.